# Review: a team's draft tips for Claude Tag

A team wrote four tips for using Claude Tag (Claude in Slack) in its channel. Each one needs a correction.

**Draft:** "Mention your formatting preference once and Claude will keep it."

Claude decides what is worth saving to channel memory, and a passing remark may not reach later threads. Tell people to be explicit, as in `remember for this channel: always post reports as a table`, and then to ask Claude what it remembers about the channel.

**Draft:** "Paste our full release playbook and ask Claude to remember it."

The memory budget for each channel is limited, and a long entry crowds out everything else. Keep saved instructions brief and put the playbook in a repository Claude can read.

**Draft:** "If Claude says it has no connection for a service, keep retrying."

The channel probably hasn't been given a connection for that service. An admin, meaning whoever manages the organization's Claude account at claude.ai, needs to add one for this channel. After that, ask Claude to use the service by name or start a new thread. The tip should also say that a scheduled job missing the connection is fixed by editing or recreating the schedule.

**Draft:** "Assume it works once the admin says it's done."

Give people a test. Asking `@Claude what can you access from this channel?` in a new thread lists the service if the fix worked.